monitoring is the skill in the Grasp plugin for Claude that is used for Grasp company monitors and monitored values. It covers what is being watched, what changed since a date or during a period, and summaries of monitor updates. Starting or stopping a recurring monitor also belongs to this skill.